# How to continue a response that stopped at a limit (Anthropic Ruby SDK)

Version 2.25.0 of the Anthropic Ruby SDK, dated 2026-12-22, added resumption, which continues a Claude API response that stopped at a limit. These steps apply to 2.25.0 and later.

1. **Opt in.** Send the `resumption-2026-10-08` beta and enable `resumption`. Both are part of continuing the stopped response.
2. **Set the server's working time if you need to.** `server_timeout_minutes`, added in the same release, sets how long the server works on a request.
3. **Branch on `stop_details`.** In the beta types, this field became a union, meaning that it can hold one of several types. Check which type you received before reading a refusal's fields. `schema_enforcement_failed` joined the beta `stop_details` types in 2.25.0, so a refusal is not the only possibility.
4. **Handle blocks that were cut off in streams.** The release taught streaming to handle incomplete blocks and replayed output. When a block was cut off, `ContentBlockStopEvent#content_block` is an `incomplete_*` block. The SDK's RBI and RBS files, which are its Ruby type signatures, include those blocks, so code that matches on block types needs a branch for them.
5. **Look at the SDK's own additions.** Version 2.25.0 shipped a middleware named `BetaAutoResumeMiddleware`, and it let threads resume a turn from its token.

If an application already reads refusal fields from the beta `stop_details`, step 3 is needed when upgrading to 2.25.0, because the change was made to the beta types themselves.